**`Networking`, `AllowedHosts`, `InjectionLocation` in C# and Go**

`Networking`, `AllowedHosts`, and `InjectionLocation` are the names that the Claude SDKs for C# and Go give to three fields of an environment variable credential in Claude Managed Agents. They correspond to `networking`, `allowed_hosts`, and `injection_location`. The Java and PHP SDKs spell the second and third of those as `allowedHosts` and `injectionLocation`. A self-hosted server checks all three fields, for example requiring that networking have the type `limited`.